The Qlik listing in the Claude Marketplace connects Claude to a Qlik Cloud tenant and covers both discovery and inspection. For discovery, users can search and explore three kinds of content: apps, datasets and data products. For inspection, they can look at schemas, profiles and trust scores. The listing presents these abilities as part of working with trusted, governed data and analytics.